A junior associate preparing a morning briefing reads a law firm blog post reporting that the FTC has issued a new rule, and she wonders whether she can cite the post as it stands. The Regulatory Source Catalog for the reg-feed-watcher skill, part of the regulatory-legal plugin in Anthropic's claude-for-legal repository, says not yet. It tells users to treat content from secondary sources and aggregators "as leads, not authority." A secondary source, in the catalog's terms, is a commentator, aggregator or law firm summarizing what a regulator published. When one of them says "the FTC issued X", the instruction is to find X on ftc.gov and only then rely on it. Items pulled from these feeds are tagged `[secondary source]` in the digest, which tells the associate which entries still need tracing back to the regulator itself.